EvenUp's model routing assigns each task to a Claude model based on where a mistake could hide. Everyday extraction goes to Sonnet or Haiku. Opus, with Opus 4.8 named as the model for EvenUp's deepest reasoning, takes the jobs where polish could conceal an error, such as making sure a document's argument holds together. Emre Yamangil of EvenUp gave the logic: "If a model gets a date wrong, that's easy to catch," because attorneys and staff can check the source page, whereas a subtly wrong argument "looks just as confident and polished as a correct one."